**Decision guide: which Bundle credential error is this?**

In the Claude API beta, a Bundle holds credentials, and requests about those credentials can fail because of what the Bundle already contains. Work through these questions to identify the cause.

**Is the status 409?** Then another credential of the Bundle may be involved, and two codes apply.

- With `credential_already_exists`, the other credential has the same `allowed_hosts` and the same `path_prefixes`. Read `credential_id` in `BetaCredentialAlreadyExistsErrorDetails` to find it.
- With `credential_host_in_use`, the other credential is read-only, and `allowed_hosts` covers a host that it also covers. Read `credential_id` in `BetaCredentialHostInUseErrorDetails`.

In both objects, `credential_id` is a string that starts with `apc_`.

**Is the status 400, and was the request a create?** Check for `credential_limit_exceeded`. It means the Bundle holds as many credentials as it can, and no request other than a create returns it. Its details object is `BetaCredentialLimitExceededErrorDetails`.

**Is the status 400 with `credential_read_only`?** The credential is read-only, and claude.ai is where it is changed. The details object is `BetaCredentialReadOnlyErrorDetails`.

Read-only credentials appear in two branches of this guide. The 400 code says that the credential is read-only, while the 409 code `credential_host_in_use` reports an overlap of hosts with a read-only credential in the Bundle. Only the two 409 details objects include `credential_id`. The two 400 details objects hold `error_code` alone.